**`BetaStopDetails` in the Anthropic Java SDK**

`BetaStopDetails` is the union type that `stopDetails()` started returning on beta messages in Anthropic Java SDK 3.27.0 (2026-12-22). A union can hold one of several types, so code has to check which type the beta `stop_details` value is before it reads a refusal's fields. The change carries a compatibility warning: any library that was built against an earlier SDK version and reads `stopDetails()` on a beta message must be rebuilt, or it can throw `ClassCastException`.